Getting an agent ready to text involves purchasing a phone number, having it verified for texting and registering the 10DLC campaign behind it. Getting it ready to call involves setting up a SIP trunk to carry the calls and proving the caller ID, which is done through a real verification call. Bird says Claude can complete both sequences within a conversation when it uses the Bird plugin, which is listed in the Claude marketplace.